**Lab exercise: build the Okta side of Claude API federation**

*Goal:* prepare Okta to issue tokens that a workload can exchange for Claude API access through Workload Identity Federation. The lab follows one common six-step path. Menus differ with the Okta org configuration and admin console version, other setups are possible, and a real deployment follows the company's own guidance and security practices.

**Part A: the service app integration**

1. In the Okta Admin Console, create an app integration of type **API Services** (OIDC, machine-to-machine) and write down the generated Client ID.
2. Configure client authentication. Choosing **Public key / Private key** (`private_key_jwt`) and registering the workload's public JWK leaves no shared secret to store. A client secret is the alternative, for environments that can store one securely.

Anthropic's Okta example might need the application's Demonstrating Proof of Possession (DPoP) requirement turned off. The production setup must meet the organization's security requirements regardless of what the lab needed.

**Part B: the custom authorization server** (the default one or a new one)

3. Set the audience to `https://api.anthropic.com`.
4. Grant a scope, for example `anthropic.access`.
5. Create an access policy with a rule that lets the app request that scope.
6. Optionally, add custom claims in the **Claims** tab.

*Check question:* A lab partner is looking for the audience among the application's settings. Where does it belong?

*Answer:* On the custom authorization server, along with the scope, the access policy and custom claims. The Client ID and the client authentication method are the items tied to the service app.